**Glossary for developers new to the Claude bash tool**

**Bash tool.** An Anthropic-provided tool for the Claude Messages API that lets Claude request shell commands. Its current version is `bash_20250124`.

**Client tool.** A tool whose work is done by the developer's application. The bash tool belongs to this kind: Claude never runs a command, and execution takes place in the developer's environment, in a shell that the application owns.

**Schema-less definition.** A tool definition sent without an `input_schema`. For the bash tool, the schema is part of Claude's model and can't be altered, so only `type` and `name` are required. The `name` value is fixed as `bash`:

```json
{"type": "bash_20250124", "name": "bash"}
```

**`tool_use` block.** The part of Claude's response that names the command to run, found at `input.command`.

**`tool_result` block.** The block in which the application reports a command's output to Claude.

**Bash session.** The shell process in which the application runs Claude's commands. Its start time, lifetime and restarts are all the application's decisions.

**Stateless API.** A description of the Claude API's relationship to that session. One request passes nothing about the shell to the next, so shell state exists only on the application's side.

**Restart.** The replacement of the current shell process with a new one, which Claude requests through `{"restart": true}`. The new session begins clean. A variable exported earlier is unset, a directory entered earlier is no longer current, and a server process started in the old session is no longer running.